Claude Tag uses tools that an admin connects to a channel, and two examples are customer systems and data systems. With CRM and support tools connected in a customer or feedback channel, Claude pulls from account notes, support tickets and feedback channels at once, and shows the messages and accounts behind every claim. With a data warehouse connected in a data or metrics channel, Claude writes the query, runs it and posts the chart with the SQL in the thread.